**Typo or not: `context_window[]` with no "s"?**

*I "fixed" it to `context_windows[]` in our Claude usage script to match `models[]` and `service_tiers[]`. A reviewer wants it reverted.*

Your reviewer is right. On `/v1/organizations/usage_report/messages`, the context window filter is singular while the other two are plural:

| Filter | Parameter | Example |
| --- | --- | --- |
| Model | `models[]` | `models[]=claude-opus-5-6` |
| Service tier | `service_tiers[]` | `service_tiers[]=batch` |
| Context window | `context_window[]` | `context_window[]=0-200k` |

All three can share one query string, as in `models[]=claude-opus-5-6&service_tiers[]=batch&context_window[]=0-200k`. These names belong to the legacy Usage and Cost API, which is supported for Claude Console organizations and called with Admin API credentials. A new integration should use the Usage and Cost Analytics API, which is in beta.